An API key or access token used for a Claude API call typically resolves to a workspace, and the response reports which one. Look in the response headers, beside `request-id` and `anthropic-organization-id`, for an ID that starts with `wrkspc_`. Calls that resolve to the default workspace report their ID in the same place. The header that holds this value is `anthropic-workspace-id`.